Months ago, a QA automation engineer found a reasoning setting that worked well with her previous model. Now she is moving to a new one and plans to copy the same value over and forget about it.

Anthropic recommends against that for people upgrading to Claude Opus 4.7. Its advice is to experiment with effort, the setting that trades reasoning against latency, rather than just porting over an old value. Opus 4.7 in Claude Code offers low, medium, high, xhigh and max, and xhigh was new in this release, so her old choice was made without it as an option.

She also does not have to commit to one level per job. In Claude Code, effort levels can be toggled during the same task to manage token usage and reasoning more effectively, for example lower for simple test edits and higher for a hard failure.